A greeting-card generator used a randomness setting to make each verse sound different. The developer points the app at Claude Sonnet 5, and every request comes back with a 400 error. The request still includes `temperature` and `top_p`.

Those fields are the cause. On Claude Sonnet 5, setting `temperature`, `top_p`, or `top_k` returns a 400 error from the Claude API. The restriction is new for Sonnet-class models, so code written for an earlier Sonnet model can run into it during migration. The developer should strip all three parameters from requests and steer tone and variety through system-prompt instructions. For the card app, that might read:

```text
Vary the rhythm, opening line and imagery of each verse. Match the tone to the occasion: playful for birthdays, gentle for sympathy cards.
```